An engineering manager at a lender watches his developers spend hours writing database queries by hand. Before proposing an AI agent, he wants a real company's numbers on time saved.

One customer testimonial on Anthropic's Claude for financial services page offers a figure. The customer said: "75% of our engineers now save 8 to 10+ hours every week using our open source AI agent for creating SQL queries (codename goose)—accelerating velocity and cutting down on busywork." SQL is the language used to query databases, and goose is that company's own agent.

On model choice, the customer added: "For the tasks we care about measuring specifically, the Claude family has performed the best." The manager should cite both points as that customer's claims. The comparison covers only the tasks that the company measured, and it refers to the Claude family as a whole.